A learning-and-development manager wants a tool that follows training calls as they happen, including the slides a presenter shares and the messages attendees type. She asks her developer whether Zoom exposes all of that live, and for which kinds of call. The answer is Zoom Realtime Media Streams (RTMS). As the `zoom-rtms` skill in the partner-built Zoom plugin describes it, RTMS provides real-time access to five kinds of live data: audio, video, transcript, chat and screen share. It provides them from Zoom meetings, webinars and Video SDK sessions.

For her tool, shared slides arrive as screen share and typed messages as chat. The developer's setup depends on the kind of call: meetings and webinars use a Zoom General App, while Video SDK sessions use a Video SDK App. In either case, a backend server receives the media.